A bike-share company runs its support-ticket summarizer as pods on Google Kubernetes Engine (GKE). The platform team wants those pods to act as a particular Google service account when they sign in to the Claude API, in the same way as the company's Cloud Run services.

Workload Identity Federation (WIF) exchanges a Google-signed identity token for a short-lived Claude API access token. For GKE pods to get such a token, the team takes two steps. It enables GKE Workload Identity on the cluster, and it binds the Kubernetes service account to a Google service account with the `iam.gke.io/gcp-service-account` annotation:

```yaml
apiVersion: v1
kind: ServiceAccount
metadata:
  name: inference-worker
  namespace: prod
  annotations:
    iam.gke.io/gcp-service-account: inference-worker@my-project.iam.gserviceaccount.com
```

The annotation's value is the email address of the user-managed Google service account. With the binding in place, the GKE metadata server returns a Google-signed token that the summarizer can exchange.